Once Claude has written its answer, a voice assistant stays silent until audio is available. The Claude Cookbook's ElevenLabs voice assistant notebook reduces that gap by streaming the speech, and its sample run received the first audio chunk 0.39 seconds after the request. The Python code passes the finished reply (`claude_full_response`) and a voice ID to the `eleven_turbo_v2_5` model in `mp3_44100_128` format, through the ElevenLabs client method `text_to_speech.stream`:

```python
audio_generator = elevenlabs_client.text_to_speech.stream(
    voice_id=VOICE_ID,
    output_format="mp3_44100_128",
    text=claude_full_response,
    model_id="eleven_turbo_v2_5",
)
```